An org-chart design, with a top agent directing team leads who direct their own workers, cannot be saved in Claude Managed Agents (beta). Each team lead would need its own `multiagent` field, and listing such an agent on another coordinator's roster is rejected with a validation error at create or update time. Using the older `coordinator` type on the team lead, rather than `multiagent_20261001`, fails the same way, and the tiers are not quietly merged. The constraint is that delegation is limited to one level.